**Q: I'm new to retrieval and my documents are huge. Is there a Claude approach that picks out whole documents?**

Yes. The Claude Cookbook guide "Summarization with Claude" (August 7, 2024) describes Summary Indexed Documents, an advanced approach to Retrieval-Augmented Generation (RAG) that operates at the document level. Each document in the corpus gets a concise summary, and a model ranks those summaries by their relevance to the query before the query is answered. The guide says that the method offers several advantages over traditional RAG techniques, particularly in two situations: when the documents are large, and when precise information retrieval is crucial. Large documents like yours match the first situation. The guide demonstrates the approach in Python on sublease agreements.